Lucía is a technical writer preparing a welcome page for new engineers at a marketplace for handmade goods. The engineers will use an AI agent to learn how Checkout.com's API works, and she wants to give them the exact names of the tools that deal with reference material.

The Checkout.com MCP, listed as a plugin in the Claude marketplace, has eight developer documentation tools, all sharing one prefix:

```
developer-documentation___api_search
developer-documentation___docs_fetch
developer-documentation___docs_search
developer-documentation___get_operation
developer-documentation___get_schema
developer-documentation___guide
developer-documentation___list_operations
developer-documentation___support_search
```

One of these is described by name in the listing: users can ask their AI agent to use the Guide tool to help choose the best integration path for their use case and tech stack. Lucía can copy all eight names onto her page and leave aside the plugin's four payment tools, which use a different prefix.